**Q: We run Claude Code's self-hosted Agent Proxy in Kubernetes on Google Cloud, with several clusters. How should the pod authenticate to Secret Manager, and is there anything to watch for?**

Set up Workload Identity so that the proxy reads Google Cloud Secret Manager as its Kubernetes service account's identity. Grant that identity the Secret Manager Secret Accessor role on only the secrets that the proxy's `gcp-secretmanager:` entries name.

Several clusters make one check matter in particular. Confirm that nothing else can run as that namespace and service account in any cluster sharing that workload identity pool. The check covers every cluster that shares the pool, not only the one where the proxy runs.